Monday brings a helpdesk agent three tickets. A designer cannot reach Claude from a hotel. A manager asks whether accounts come from the company directory. An analyst cannot install a desktop extension that he found.

The agent starts with the Compliance API's effective organization settings, at `GET /v1/compliance/organizations/{organization_id}/settings`, which show the enforced state after all policies are applied.

For the designer, `ip_allowlist_enabled` (admin setting "IP allowlist") reports whether access is limited to the addresses in `ip_allowlist_ip_ranges`. If it is true, the agent compares the hotel's address with those ranges. For the manager, `directory_sync_enabled` reports whether directory sync (SCIM) is on. For the analyst, `desktop_extension_allowlist_enabled` (admin setting "Desktop extension allowlist") reports whether members can install only the desktop extensions on the organization's allowlist. A true value points to the extension being absent from that list.